Betty Woods of Miro described Claude Cowork as acting as her career coach. In a customer Q&A with Anthropic, the Scaled Success Lead for Global Programs explained that she built skills in Cowork that pull coaching themes and wins from her meetings, both internal and external. She tracks what the skills pull out for use in performance reviews.